**Q: Where do the system prompt and MCP servers belong in Claude Managed Agents? I was about to put them on the environment.**

They belong to the agent. In the Claude Managed Agents beta, an agent is the definition made of five things: the model, the system prompt, tools, MCP servers and skills. The environment covers a different matter, namely where sessions run.

This Python SDK call defines an agent with a model, a system prompt and tools:

```python
from anthropic import Anthropic

client = Anthropic()

agent = client.beta.agents.create(
    name="Release Notes Writer",
    model="claude-opus-5-6",
    system="You write clear, concise release notes.",
    tools=[
        {
            "type": "agent_toolset_20260401",
            "configs": [
                {"name": "web_search", "enabled": False},
                {"name": "web_fetch", "enabled": False},
            ],
        },
    ],
)

print(f"Agent ID: {agent.id}, version: {agent.version}")
```

The returned object carries the agent's `id` and `version`.